Priya, a marketing analyst, asked Claude in a claude.ai chat to export a large customer list through a connector, then noticed she had picked the wrong month. The export runs as an MCP task, a long Model Context Protocol tool call that the connector's server keeps working on by itself. To halt it, she tells Claude in that same chat, for example `stop the export task`. On a computer, she can instead hover over the tool call that launched it and select **Stop**, if that button appears. In a Claude Code cloud session, asking Claude in the session that started the task also checks or stops it.

Neither kind of stop guarantees that the server quits. She should ask Claude to check the task afterward. If the job is still going, she looks for a cancel option among the server's other tools or in the service running it.